A deal coordinator has to arrange for a shortlisted buyer to hear directly from the executives of the company being sold. He has a room and a date but is unsure what else the note to the buyer should say.

Step 4 of the process-letter skill describes a management meeting invitation in six parts. The skill is in the Investment Banking plugin of Anthropic's anthropics/financial-services repository. Logistics come first: date, time, location or video link, and duration. Attendees come next, meaning who from the company will present and who from the buyer should attend. The invitation then gives the agenda and the ground rules. Materials states what will be distributed, such as the presentation deck and data room access. Follow-up closes the invitation by explaining the process for submitting additional questions after the meeting.